**Questions and answers on agent evals**

*What does Anthropic's AI-native SDLC playbook mean by evals?*
It describes them as the AI-native counterpart of stage-gate QA. In practice they form a suite that runs whenever the agent's configuration changes. After a prompt rewrite or a swap to a new model, the suite shows whether the agent still does the work to the same standard.

*Must the suite run on every change?*
Not always. Depending on the use case, the playbook says, some teams may prefer offline runs on a set cadence. Its own steps cover the continuous approach.

*Where do the first cases come from?*
The platform engineer collects 20 to 50 real tasks from recent work along with their expected or accepted outcomes. Each becomes an eval, consisting of the prompt and the checks that define acceptable: tests pass, lint clean, behavior unchanged, policy followed.

*What has to exist first?*
A CLAUDE.md and the feedback loop (Claude's means of verifying its own work) are prerequisites. The infrastructure is CI able to run Claude Code non-interactively and an API key with budget for eval runs.

*Is the suite ever finished?*
The playbook says to regard it as live. Cases that once discriminated stop doing so as models improve, so new ones drawn from ongoing monitoring must be added. Every production incident also yields an eval, written by the team that owned the incident and kept as a regression test.

*How is success judged?*
Leading indicators are the pass rate over time and the time a production incident takes to become a permanent eval. The lagging indicator sets regressions caught in CI against regressions found in production.